**I set `CLAUDE_CODE_MAX_MCP_DESCRIPTION_LENGTH` to a small number to trim MCP text in Claude Code. That applies to every server without exception, right?**

Not to every one. The variable, available in Claude Code v2.1.280 or later, sets the character count at which Claude Code cuts MCP server instructions and tool descriptions. Some of the MCP servers that Anthropic hosts at `api.anthropic.com` are exempt. Their tool descriptions and server instructions arrive in full, and no value of `CLAUDE_CODE_MAX_MCP_DESCRIPTION_LENGTH` shortens them. The exemption covers some of those Anthropic-hosted servers, so don't assume it holds for all of them. For the other servers in your session, your number takes the place of the default 4,096 and 16,384 character limits.